Two administrators at a game studio edit the same Claude configuration within minutes of each other, and they want to know whose change stuck. Later, one of them gets a 400 while editing a different configuration.

Both questions have answers in the beta Claude Tag API, where a Bundle holds instructions, Plugins and repository access. Three endpoints share the same rules:

```
POST /v1/organizations/claude_tag/bundles/{bundle_id}
POST /v1/organizations/claude_tag/bundles/{bundle_id}/plugins
POST /v1/organizations/claude_tag/bundles/{bundle_id}/repositories
```

These are Update Bundle, Update Bundle Plugins and Update Bundle Repositories. On each of them, when two updates arrive, the later one wins, so the second administrator's edit is the one in effect.

For the error, one cause applies to all three endpoints: certain Bundles are managed in claude.ai, and trying to update such a Bundle through any of them returns 400.